**Updating 50 PDF fields from a spreadsheet**

Suppose Claude is asked to take spreadsheet data and update 50 fields of a PDF form. With nothing checking its work, it might name a non-existent field, produce values that conflict, leave out a required field, or apply an update the wrong way. An Agent Skill, which packages instructions and scripts for Claude, can guard against these errors by adding a step to its form-filling workflow. The planned edits go into an intermediate file, a script validates it, and the edits are applied afterward. In this instance of the plan-validate-execute pattern, the plan file is named `changes.json`.